**Decision guide: an Anthropic telemetry destination is disabled**

An OpenTelemetry destination is an OTLP/HTTP endpoint, with its settings, that receives exported spans. It belongs to an organization, and each workspace's spans are sent to every enabled destination covering that workspace. Being enabled is therefore a condition of receiving them. The questions below use the `anthropic_beta_telemetry_destination` data source in the Anthropic Terraform provider.

**Is the destination receiving deliveries?** Read `state`. It has two nested attributes, `enabled` and `disabled`.

**Who disabled it?** Look at the read-only `state.disabled.reason`. It says whether a caller or the API was responsible and, in the API's case, why. Four nested attributes exist: `caller`, `invalid_address`, `redirect` and `sustained_failure`.

**Can Terraform flip it back?** No. Terraform does not change `state`.

**Which route restores it after the API has disabled it?** There are three, and they differ in risk.

| Route | Result | Caution |
|---|---|---|
| The Console | Enables the destination again | None stated in the provider docs |
| The API | Enables the destination again | None stated in the provider docs |
| `terraform apply -replace` | Gives an enabled destination | Deletes the old destination first |

The provider's documentation directs users to the Console or the API. Replacement through Terraform depends on the API accepting the new destination. Because the old one is already gone by that point, a refusal stops export.